While an immunotherapy study is still being drafted, a site selection manager is asked who could lead it at university hospitals. Her list so far comes from conference badges and colleagues' memories, and she suspects it misses active researchers.

The ClinicalTrials.gov connector in Claude can locate investigators in a therapeutic area as part of protocol design work. With the connector enabled under Settings > Connectors, she writes:

```
Find principal investigators at academic medical centers conducting immunotherapy trials
```

The connector's `search_investigators` tool is built for such requests. It identifies principal investigators and research sites running trials in a specific therapeutic area, and it returns names, roles, institutional affiliations, facility locations and associated trial information. Those details support both site selection and investigator verification, so she can check the names she already has while finding new ones.